Before any second attempt, the backend of a cooking-school chatbot writes the declined question to a review table and picks a backup model from its own settings file. The developer built this path for Claude Opus 5.6 responses with `stop_reason: "refusal"`, the sign that a safety classifier declined the request, and wants to keep it.

Claude Platform has a feature for this case. Fallback credit is meant for developers who write the retry of a refused request themselves instead of using server-side fallback, where the platform performs the retry. For a request refused on Claude Opus 5.6, fallback credit applies to retries on three models: Claude Opus 4.8, Claude Opus 5, and Claude Opus 5.5.

The developer should therefore check that the settings file points to one of those three, for example `claude-opus-5-5`. Fallback credit is in beta.